A member who can't reach the organization plugin marketplace, the skills bundled with Claude Code, or skills in their Claude account is seeing the default for a Claude Enterprise organization under the HIPAA configuration. Those features, whether the account skills came from the member or the organization, plus Claude's skill and plugin suggestions, wait on one switch named **Skills**, which an Owner finds in **Organization settings > Plugins & skills** under the "Policy" tab. Enabling it adds no Business Associate Agreement (BAA) coverage, so protected health information (PHI) stays out. No setting restores Claude's suggestions of connectors to add.